**Server keeps the conversation, so it's cached, right?**

*I figured message threads replace prompt caching since Claude already holds my history.*

They're separate. A message thread (beta) shrinks what you upload, while prompt caching still depends on breakpoints you place. To cache each turn, repeat one top-level `cache_control` on the create request and every continue request, as in this Python SDK call:

```python
client.beta.messages.create(
    model="claude-opus-5-6",
    max_tokens=1024,
    cache_control={"type": "ephemeral"},
    messages=new_messages,
    thread={"type": "continue", "previous_message_id": previous.id},
    betas=["message-threads-2026-08-12"],
)
```

The API applies it to the last cacheable block of that request's `messages`, so the turn reads earlier conversation from the cache and writes the new part. It's a fixed field, so the value must match throughout. Nothing is cached until the conversation with `system` and `tools` reaches the minimum cacheable length.